**`completed` task status (MCP Tasks extension)**

`completed` is the status that a task takes when its request has finished successfully, according to SEP-2663, the Model Context Protocol (MCP) Tasks Extension proposal created 2026-04-27. A task is the handle a server can return for a request that it processes asynchronously. Once the status is `completed`, the output is available in the `result` field. The status also covers tool calls whose results carry `isError: true`, so it does not show that the tool itself reported success. SEP-2663 is Final, and the current MCP specification holds the authoritative requirements.